**Q: Surely an unused setup token on our Claude Enterprise MCP tunnel is harmless? We're bringing our own certificates, so I planned to clean it up later.**

Deal with it first. When you use your own certificates (your own certificate authority, or your own server certificate) and the tunnel already has a setup token, revoke the token and check the tunnel's CAs before you set up the certificates. Until the token is revoked or expires, its holder can add or revoke a CA on the tunnel.

An Owner revokes it under **Setup tokens** on the tunnel's page. Revoking doesn't remove a CA that the token added, so print the CA fingerprint of each install and have the Owner compare them with **Certificates** on that page. Then continue with certificate setup, and skip the revocation step when you reach it later.